Enabling prompt caching on tool definitions is the recommended first step for a high-volume agent on Claude Platform, and it belongs in place from the start. A cache write, the act of putting the definitions into the cache, carries a 25 percent markup over base input pricing. That markup pays back on the second request that hits the cache. With payback arriving that early, a high-volume agent has little reason to postpone caching its tool definitions.